**A client that gives up before the answer starts**

A request can time out on the client side although nothing is wrong with it, because the client was waiting for text during a stretch that the model spent reasoning. Claude Sonnet 5.6 always has thinking on, and it doesn't deliver a summary of its reasoning until that reasoning has finished. Two kinds of integration must guard against these timeouts: clients that wait for text, and applications that reach Claude Sonnet 5.6 through LiteLLM.